**What does "MTok" mean in Claude's batch price list, and is it only my prompt tokens that get the discount?**

MTok is short for a million tokens. A rate written as $5 / MTok means you pay $5 for each million tokens, so 200,000 tokens at that rate come to $1.

The discount isn't limited to prompts. The Message Batches API, which processes large sets of Messages requests asynchronously, bills all usage at 50 percent of the standard Claude API prices. That half-price rate covers the input tokens you send and the output tokens Claude generates. Each model therefore has two batch rates, one for input and one for output, and both are expressed per MTok. Claude Opus 5.6, for instance, is $2 / MTok for batch input and $10 / MTok for batch output.